To equip a Claude Managed Agents agent with Excel handling and your own organization's expertise from TypeScript, write one object literal per skill. The pre-built skill is named directly, while the custom one uses the ID that the Skills API gave it:

```ts
const agent = await client.beta.agents.create(
  {
    name: "Financial Agent",
    model: "claude-opus-5-6",
    system: "You are a financial analysis agent.",
    skills: [
      { type: "anthropic", skill_id: "xlsx" },
      { type: "custom", skill_id: "skill_abc123", version: "latest" },
    ],
  }
);
```

The key is spelled `skill_id` in TypeScript too. These objects form the `skills` array of the `client.beta.agents.create()` call.